`ant`, the CLI used to sign in to the Claude API and to run Claude Managed Agents (beta) CLI examples, has both a Homebrew and a curl install on macOS. With Homebrew:

```bash
brew install anthropics/tap/ant
```

With curl:

```bash
curl -fsSL https://platform.claude.com/install/ant.sh | sh
```

The curl version is not limited to Macs, as it also works on Linux and in WSL (Windows Subsystem for Linux).